**Q: I assume I'd have to upgrade to a higher Brevo tier before I can connect it to Claude?**

That assumption is mistaken. The Brevo plugin's listing in the Claude marketplace says it is "Available on all Brevo plans." Whichever Brevo plan your account is on, the listing presents the plugin as open to it. The plugin connects a Brevo account to Claude so that you can analyze email campaign performance and A/B test results, look up contacts, explore audience segments, and have Claude create HTML email templates and drafts of email and SMS campaigns. The availability statement concerns Brevo's plans specifically.